An operations manager at a manufacturer knows her department's processes better than anyone, yet every small tool she wants built waits in the engineering queue. She wonders whether AI that writes code is meant only for programmers.

In Anthropic's 2026 Agentic Coding Trends Report, the third of four priorities for 2026 is extending agentic coding beyond engineering. Agentic coding is development in which AI agents write the code while people orchestrate them. The stated purpose of extending it is to empower domain experts across departments, meaning people whose expertise lies in their own field of work. The report counts this among the areas that demand immediate attention from organizations planning their 2026 priorities, which gives the manager something to cite when she asks leadership to include departments like hers in its plans.